`choices[].message` is the object holding Claude's reply in a response from the OpenAI SDK compatibility layer, Anthropic's feature for using an official OpenAI SDK with the Claude API. Three of its fields are fully supported: `role`, `content` and `tool_calls`. In Python, given a `client` whose base URL is the Claude API:

```python
response = client.chat.completions.create(
    model="claude-sonnet-5-6",
    messages=[{"role": "user", "content": "Who are you?"}],
)
print(response.choices[0].message.content)
```

The response from this layer does not include Claude's thinking.